**I've taught seventh grade for years and usually know which part of a standard I want to probe. Do I get a say in what the `k12-check-for-understanding` skill focuses on?**

You do. In Step 3, the skill has Claude state its selected learning component, one separable idea within the standard, in one plain sentence in a teacher's words, naming any constraint it carries. Claude then gives one line of rationale and asks one direct question, and is told not to proceed to Step 4, building the check, until you answer. If you redirect to a different component, or to more than one, your choice becomes the scope anchor. Claude is to restate it with its rationale in one line and scope every item to it.